Race day is the busiest time for a marathon-tracking app's live commentary feature, which calls the Claude API. The engineering manager has been asking developers in chat to go easy on Claude Code that weekend so the feature has room.

A setting on Claude Platform replaces the request. When members sign in to Claude Code with their Claude Console accounts, they are added to the automatically created Claude Code workspace, which keeps Claude Code traffic separate from the organization's other API workloads. Claude Code usage is rate-limited separately.

Admins can also cap its share of the organization's limits. The control is under Rate limits in the Claude Console, at `platform.claude.com/spending/rate-limits`. An admin sets the cap there, and the developers' Claude Code usage is held to that share.